`layout-change` is the Socket.io event in the Zoom plugin's sample code for syncing a Layers API immersive layout. The host emits it with a `participants` array whose entries hold `uuid`, `x`, `y`, `w` and `h`. Every participant listens for it, loops over `layout.participants`, and calls `zoomSdk.drawParticipant` once per entry with `zIndex: 1`.

```javascript
socket.emit('layout-change', {
  participants: [
    { uuid: 'a', x: 40, y: 100, w: 580, h: 500 },
    { uuid: 'b', x: 660, y: 100, w: 580, h: 500 }
  ]
});

socket.on('layout-change', async (layout) => {
  for (const p of layout.participants) {
    await zoomSdk.drawParticipant({
      participantUUID: p.uuid,
      x: p.x, y: p.y, width: p.w, height: p.h, zIndex: 1
    });
  }
});
```